Marisol runs a small pottery studio and handles its Instagram account herself between classes. She wants help with the whole job of making still-image posts, from the first brief to the final check, and she would rather add one thing to Claude than hunt for separate tools.

Instagram Posts Skills - Automations.app fits that need. It is a plugin listed in the Claude marketplace on claude.com, and it bundles 12 Instagram Posts Agent Skills. According to its listing, the skills cover static feed post briefs, single-image design, carousel storyboards, captions, educational and product posts, offers, social proof, brand voice, accessibility, and approval-ready publishing handoffs. That range runs from planning a post through to handing it over for approval. Marisol can get the plugin through the "Add to Claude" link on its marketplace page, which opens in a new tab.